**Spelling out the provider when constructing a Ruby client for Claude**

After OpenTelemetry has been configured, a team may prefer that the line creating its Claude API client shows which provider handles the client's spans. The Anthropic Ruby SDK allows the provider to be named in the constructor call, inside the hash of tracing settings.

```ruby
client = Anthropic::Client.new(open_telemetry: {tracer_provider: OpenTelemetry.tracer_provider})
```

On the right-hand side, `OpenTelemetry.tracer_provider` supplies the provider object. The key that receives it is `tracer_provider:`, a member of the `open_telemetry:` hash.